**Five multi-agent coordination patterns compared**

According to Anthropic's article "Building multi-agent systems: When and how to use them" (January 23, 2026), most multi-agent architectures follow one of five coordination patterns: generator-verifier, orchestrator-subagent, agent teams, message bus and shared state. A coordination pattern is the arrangement by which separate LLM agents receive work and exchange results.

| Pattern | How it coordinates | When to use it |
|---|---|---|
| Generator-verifier | A generator and a verifier loop until the output is accepted | Quality-critical output with explicit evaluation criteria |
| Orchestrator-subagent | A lead agent plans and delegates; each subagent ends after one bounded task | The task breaks down clearly |
| Agent teams | A coordinator assigns work to teammates that persist across assignments | Parallel, independent, long-running subtasks |
| Message bus | Agents publish and subscribe through a router | Event-driven pipelines with a growing set of agents |
| Shared state | Agents read and write a shared store directly, with no central coordinator | Collaborative work where agents build on each other's findings |

Orchestrator-subagent and agent teams both put one agent in charge of handing out work, and they differ in how long the workers last. A subagent finishes after a single bounded task, while a teammate stays on from one assignment to the next.

Message bus and shared state differ in what connects the agents. On a message bus, a router sits between publishers and subscribers. With shared state, agents go straight to a common store and nothing coordinates them centrally.

Generator-verifier is defined by repetition: the two roles keep cycling until the output is accepted, and Anthropic recommends it where quality is critical and the evaluation criteria are explicit.